# Choosing how to pay for a linked customer's request yourself

Linked billing is a beta feature of Claude Platform OAuth apps on the Claude API. After a customer approves your app, their Claude organization is connected to one of your user profiles, and on each request you choose whether they pay or you do. This guide covers the case where you, the operator, pay.

Either way of paying still names the customer. Put their user profile ID in the `anthropic-user-profile-id` header, which the Python SDK fills in from `user_profile_id`. What varies is the `billing_policy` body field.

**Option 1: omit `billing_policy`.** The `user-profiles-billing-2026-10-01` beta header is optional in this case, so the regular Messages method works:

```python
import anthropic

client = anthropic.Anthropic()

message = client.messages.create(
    model="claude-opus-5-6",
    max_tokens=1024,
    messages=[{"role": "user", "content": "Hello, Claude"}],
    user_profile_id="uprof_01HV9Z",
)
```

**Option 2: set `bill_to` to `"self"`.** The payer is now written into the request, and the beta header becomes mandatory:

```python
import anthropic

client = anthropic.Anthropic()

message = client.beta.messages.create(
    model="claude-opus-5-6",
    max_tokens=1024,
    messages=[{"role": "user", "content": "Hello, Claude"}],
    betas=["user-profiles-billing-2026-10-01"],
    user_profile_id="uprof_01HV9Z",
    billing_policy={"type": "billing_policy", "bill_to": "self"},
)
```

| Your situation | What to send |
| --- | --- |
| You want to pay without a beta header | Option 1 |
| You want the request to state that you pay | Option 2 |
| Anthropic has limited your organization to billing customers | Neither |

The last row rules out both forms. An organization under that limit must bill the customer, and the Claude API refuses an operator-paid request with `linked_billing_required`, whether `billing_policy` is absent or says `"self"`.